# How to Fix scvi-tools Problems by Changing the Data

Several fixes in the scvi-tools skill's troubleshooting guide, which ships with the Bio-Research plugin in Anthropic's anthropics/knowledge-work-plugins repository, edit the AnnData object instead of the model. Here `sc` is scanpy and `np` is NumPy.

**Drop problematic cells and genes when the training loss is NaN.** Bad data is one of the guide's three causes, beside numerical instability and learning rate issues. Filter with `sc.pp.filter_cells(adata, min_genes=200)` and `sc.pp.filter_genes(adata, min_cells=3)`, then remove zero-count cells with `adata = adata[adata.X.sum(axis=1) > 0].copy()`. The guide adds that gradient clipping is built into scvi-tools and trains with `model.train(max_epochs=200, early_stopping=True)`.

**Subsample when a single batch dominates clusters.** Unbalanced batch sizes or incomplete integration cause this, according to the guide. Print `adata.obs['batch'].value_counts()`, take the smallest count, sample that many cells at random and without replacement from each batch, and join the pieces with `sc.concat`.

**Select and binarize peaks when PeakVI clusters poorly.** Keep the more variable peaks using scikit-learn, then reduce the matrix to zeros and ones.

```python
from sklearn.feature_selection import VarianceThreshold
selector = VarianceThreshold(threshold=0.05)
adata = adata[:, selector.fit(adata.X).get_support()].copy()
adata.X = (adata.X > 0).astype(np.float32)
```

**Align cells when MultiVI's modalities differ in cell count.** The RNA and ATAC objects need the same cells in the same order, so subset both to their shared cell names.

```python
common_cells = adata_rna.obs_names.intersection(adata_atac.obs_names)
adata_rna = adata_rna[common_cells].copy()
adata_atac = adata_atac[common_cells].copy()
```